# Annotated log: one afternoon in an Inference hooks archive

A Claude Enterprise organization runs an AI security server that blocks nothing. It stores each transcript that Inference hooks deliver and always responds with the same verdict:

```json
{"action": "allow"}
```

This gives push-based, real-time archival as an alternative to polling the Compliance API, and the same traffic supplies prompt telemetry on how the organization uses Claude at the moment of use. **Validate tool calls** is on. An analyst compares what one user did with what arrived.

**14:02, a question in a claude.ai project.** A `prompt` event arrives, because the inference request behind a conversation is a governed request. The system prompt and tool definitions are absent, as they always are. The project instructions might be missing too, since content supplied outside a message (saved preferences, project instructions, project documents, selected code) might not be inspected.

**14:03, Claude reads the user's saved memory.** No `tool_call` event lists the call. These events might omit some of claude.ai's own tools, including those that read the user's own past chats and saved memory or give Claude the local time.

**14:05, a follow-up message.** The new `prompt` event includes the memory call and its result, which stayed in the conversation. Without a follow-up, no such event would have carried them.

**14:30, the user creates a smart report.** What the user typed and uploaded is governed. The model calls Anthropic makes to build the report are not sent.

**15:10, the user opens a session to fix a Claude Security finding.** The session is governed, while the hosted scan (beta) behind the finding was never sent to the endpoint.